**So with the time Claude freed up, Cyera employees took on tasks that weren't in their job before, right?**

That isn't how Joe Tustin, Principal Technologist, Applied AI at Cyera, described it. He said employees were moving time toward work that had been part of their job all along. In Anthropic's Cyera case study he put it this way: "People are finding it's not that it was never part of their job, but they never had time to do that part of their job." Tustin also thought it affected how people felt about work: "Once people get to that point where they're like, now I'm creating things because I'm having fun, I think people are enjoying it a lot more."